The Function Health connector, once enabled in Claude, supports questions about nutrition, specific health areas, and change over time. A Function member reviews nutrition plans with "Show me my nutrition plan." A health question can be as short as "How's my heart health?" Progress is tracked with "How have my lab results changed since my last Function test?" The connector serves Claude Pro, Max, and Ultra users in the United States.